The `add()` and `list()` methods of `client.beta.sessions.resources` work as a pair in the Python SDK for Claude Managed Agents (beta). `add()` attaches a file already uploaded through the Files API to an existing session. `list()` calls `GET /v1/sessions/{session_id}/resources` and returns entries in `.data`, each with an `id` and a `type`.

```python
resource = client.beta.sessions.resources.add(
    session.id,
    type="file",
    file_id=file.id,
)
listed = client.beta.sessions.resources.list(session.id)
for entry in listed.data:
    print(entry.id, entry.type)
```